When a sign-in attempt fails, the Compliance API Activity Feed uses the email address to decide which linked organizations under the parent receive a copy of the activity: those of the member with that address. This rule covers `sso_login_failed` and `magic_link_login_failed`. For a successful sign-in or a sign-out, the member's own linked organizations each get the copy, and the types involved are `user_logged_out`, `social_login_succeeded`, `magic_link_login_succeeded`, and `sso_login_succeeded`.